A Claude Code session can take in an extra directory with `/add-dir`. Starting with release 2.1.118 on April 23, 2026, a user working in that added directory could locate such a session from there and pick it up again. The two command-line flags that gained this ability were `--resume` and `--continue`:

```bash
claude --resume
```